**`"Edit(/**)"` in repository settings**

`"Edit(/**)"` is a file-tool permission rule scoped to the workspace, the form suited to repository-committed settings in a Claude Code self-hosted environment. Its single leading slash is relative to the project root. A bare file-tool rule such as `"Edit"`, which matches regardless of path, is acceptable only in the `settings.json` on the runner host and not in a repository. Self-hosted environments run cloud sessions on your own infrastructure and are in public beta on Team and Enterprise plans.